**Running SQL against a data warehouse from @claude**

Running SQL from the @claude agent (Claude Tag) is supported for three data warehouses, and the other operations differ by service. Fetching schemas, managing jobs and listing datasets and tables come with the bigquery plugin. Polling results and listing schemas and tables come with the redshift plugin. Polling and fetching the results of SQL statements, along with warehouses, come with the snowflake plugin. These three data-warehouse plugins are part of Anthropic's claude-tag-plugins repository.